To keep team workflows organized, a RingCentral Team Chat user may need to add, look up or change shared items such as team tasks, notes, calendar events and code snippets. Creating, retrieving and updating those shared artifacts is possible from Claude through the RingCentral Chat plugin, which is listed in the Claude marketplace and is currently at the Beta stage.